At least 1024 tokens and strictly below `MaxTokens`: that is the valid range for a thinking budget on older Claude models in the Claude API, meaning models earlier than Opus 4.6 and Sonnet 4.6. With `MaxTokens` at 16000, a budget of 8000 fits, while 16000 or 512 does not.

```go
// inside anthropic.MessageNewParams
MaxTokens: 16000,
Thinking:  anthropic.ThinkingConfigParamOfEnabled(8000),
```

In the Anthropic Go SDK, the budget is the argument to `anthropic.ThinkingConfigParamOfEnabled`.